**Why an environment key cannot read a work item's details**

Neither the environment key nor a work item's own `secret` will authenticate a request for the details of one work item, a unit of work in a self-hosted environment. A Claude API key is the credential that works. The exceptions are Claude Platform on AWS and Claude Models on Google Cloud (Anthropic managed), where the platform's own credentials take its place. These rules apply to Get Work Item, the beta endpoint at `GET /v1/environments/{environment_id}/work/{work_id}`.